**Q: What value should I give `taskOutputMaxChars` to get longer output from the `TaskOutput` tool in Claude Code?**

On Claude Code v2.1.277 and later there is nothing to tune, because the setting is gone. `taskOutputMaxChars` was removed in v2.1.277, and the `TaskOutput` tool whose output it sized was removed together with it. If you came across the key in an older guide or an existing `settings.json`, that advice dates from before the removal. Since both the tool and its size setting left in the same version, adding or changing `taskOutputMaxChars` on v2.1.277 or later has no `TaskOutput` tool to apply to.